A beekeeper's hive-inspection app turns spoken notes into structured records and calls a small tool to look up past visits, all with Apple's on-device model. To get Claude's answers, the developer has begun sketching a second networking layer with its own streaming and tool loop.

He can drop the sketch. Claude for Foundation Models, a beta Swift package at `github.com/anthropics/ClaudeForFoundationModels`, offers Claude as a server-side language model within Apple's Foundation Models framework on the OS 27 betas. It makes Claude conform to the framework's `LanguageModel` protocol, so the familiar session type drives it:

```swift
let model = ClaudeLanguageModel(name: .sonnet5, auth: auth)
let session = LanguageModelSession(model: model)
```

With that session, `respond(to:)`, streaming, guided generation and tool calling all work the way they do with the on-device model, which covers his structured records and his lookup tool.